Inactive members of Claude for Government are signed out according to a value that can get shorter, but never longer, at lower levels of configuration. An organization owner can therefore reduce the period that the tenant set and cannot lengthen it. Administrators review it on the Config page under Sessions and access, where it is labeled Session idle timeout.